A surf forecasting site renders its tide report as PDF bytes in memory. The C# developer passes the array straight into the upload call to Claude, and it compiles, but he finds nowhere to say what the document is called or that it is a PDF.

The short form compiles because `BinaryContent`, the Anthropic C# SDK type that holds upload data for the Claude Files API, converts implicitly from both `Stream` and `byte[]`. To set a file name and a content type, he builds the `BinaryContent` himself and fills in `Stream`, `FileName` and `ContentType`:

```csharp
byte[] reportBytes = File.ReadAllBytes("tides.pdf");

FileMetadata meta = await client.Files.Upload(new FileUploadParams
{
    File = new BinaryContent
    {
        Stream = new MemoryStream(reportBytes),
        FileName = "tides.pdf",
        ContentType = new("application/pdf"),
    },
});
```

Here `client` is an `AnthropicClient`. Calling `client.Files` without a beta header requires SDK 12.41.0 or later.